Workload Identity Federation (WIF) is how an automated job obtains a token with the `org:admin` scope, the short-lived credential that manages a Claude Console organization. It applies when the platform that runs the job has an identity provider. Setup falls to an admin, who creates a federation rule granting `org:admin`. WIF is one of two routes to this token. The other is meant for a person at a terminal, who signs in with the `ant` CLI and requests the same scope.